A short-lived failure to look up a user's environment can interrupt a one-to-one DM with Claude Tag in Slack, and a second mention of Claude usually gets past it. Channels don't show this error, since they use the organization's setup while one-to-one DMs depend on the person's own claude.ai account. The reply that usually signals this glitch reads: "I couldn't find a Claude Code environment for your account. Set one up at claude.ai/code and try again."